Seeing "Usage limit reached · wrapping up" in Claude Code means that the plan's five-hour session limit arrived in the middle of a response and Claude Code is finishing the step it was on. This short extension is called the wrap-up allowance. It has a small cap and is not free, since the usage is charged against the weekly limit. A fresh message sent after hitting the limit gets no such extension. Availability varies by account while the feature rolls out gradually.